Halfway through building a workflow, a junior security analyst finds that the data from one step must be reshaped before the next step can use it. She can say in plain words what she wants, but she can't write the code.

On the Tines workflow automation platform, the feature for this is Automatic Transform Mode. Anthropic's case study on Tines says that Claude Haiku powers it, and that it carries out complex data transformations without code. Users compose sophisticated data manipulations through natural language, so the analyst describes the change she needs in words. According to the case study, this eliminates the dependency on engineering resources for complex data manipulation. Automatic Transform Mode is one of three Tines features built on Claude, alongside Workbench and Agents.